**Q: Why isn't an MCP extension's maturity in the repo name, like `beta-ext-something`? That seems easier to spot.**

An earlier draft of SEP-3392 (Extension Lifecycle, created 2026-09-25) did use repository names, but the accepted design uses a directory: `specification/experimental/`, `specification/beta/` or `specification/stable/`. A name allows one stage per repository, and a single area of the Model Context Protocol often has work at several stages. Directories let that work share one repository. They also avoid renames, which would break package names and module paths at each stage change.

There is a cost to plan for. GitHub doesn't redirect moved paths, so links to an old path on the default branch break. Links to a tag or commit survive, and the extensions page on the MCP website is the stable entry point.